# A handover conversation: two workflow runs, one still paused

Priya was taking over a service built on Claude Managed Agents (beta, header `managed-agents-2026-04-01`). Tomas showed her two sessions that had each reached their budget, a hard cap on cost at public list rates, and gone idle with `budget_reached`. Each had one open workflow run.

**Priya:** You raised both caps. Only the first session's run shows a `workflow_run.status_running` event. Why?

**Tomas:** The budget paused that run. An accepted update, whether it changes the budget or removes it, restarts what the budget paused without any more action from us, and each such run gets that event.

**Priya:** And the second?

**Tomas:** Someone sent `user.interrupt` while that session was at its cap, and the interrupt paused the run. A run paused by an interrupt stays paused after the budget update and gets no running event from it, even when the interrupt arrived at the cap.

**Priya:** How do I restart it?

**Tomas:** With a `user.message` asking the agent to continue its runs.

**Priya:** Could I have sent that message before raising the cap?

**Tomas:** No. At or over budget, the session takes only events that settle work in progress: `user.tool_confirmation`, `user.tool_result`, `user.custom_tool_result` and `user.interrupt`. A `user.message` would start new work, so it comes back as a 400 error that names those four.

**Priya:** Then the order is fixed. I change or remove the budget, and the message follows.

**Tomas:** Yes. Remember also that removal is permanent for a session, so change the cap when you still want one. Its amount is a string in US cents, and it has to be strictly greater than the list cost already consumed.